A dependency-upgrade advisor is going to be asked about library versions shipped in September 2026, and its developer wants to know which Claude models are likely to have dependable knowledge of that month without extra help.

The figure to compare is the reliable knowledge cutoff, the date through which a model's knowledge is most extensive and reliable. Claude Mythos 5.2 has June 2026 for this cutoff, and its training data cutoff is also June 2026, even though it was released on November 9, 2026. Claude Fable 5.2 and Claude Haiku 5.5 share the June 2026 reliable cutoff. Claude Opus 5.6 and Claude Sonnet 5.6 reach October 2026, which includes September. The developer can either choose one of those two models or keep Claude Mythos 5.2 (verified organizations only) and put the September changelogs into the prompt, using its 1M-token context window.